**Q: My launch review came back as a long memo plus a short block at the end. Why two, and which goes where?**

Step 6 of the launch-review skill, in the product-legal plugin of Anthropic's claude-for-legal repository, requires both outputs, and neither is optional. The privileged launch review memo is printed first. A redacted ticket comment follows, set off by this divider and header:

```markdown
---

## SAFE TO POST TO TRACKER (non-privileged)
```

Paste only that redacted block into the tracker. The memo is internal legal work product. It belongs in your matter file, which may be Drive, a DMS or wherever the plugin's CLAUDE.md config says review docs go, and it is distributed only to people inside the privilege circle.